# Review Comments on a Claude Plugin Launch Plan

The plan under review covers a Claude plugin with skills and an MCP connector backed by a remote MCP server that the team hosts. The company is on a Claude Team plan.

> *Plan item 1: Submit only the plugin to the directory.*

Add a second submission. The plugin goes in as a plugin bundle, and the server should go in too, as an MCP connector. Submitting the server as a connector is what gives the organization the connector's listing and dashboard, and it allows the two listings to be paired.

> *Plan item 2: The lead developer, who isn't an Owner, submits on launch day.*

Reassign this. Submitting is open to anyone on a paid Claude plan, but on Team and Enterprise plans an Owner does it. Schedule time with an Owner, who submits both items from the developer portal at claude.ai/directory/manage.

> *Plan item 3: Cut a plugin release each time the server gains a tool.*

Drop these releases from the schedule. New tools on the remote server reach every plugin that references it without a new plugin release.

> *Plan item 4: List the staff-only companion plugin in the directory as well.*

A plugin meant only for your own organization doesn't go through the directory. Choose its pieces (connector, skills, commands, agents, UI) by the same reasoning as for the public plugin, then distribute it as a custom connector and an organization plugin.